**Questions and answers: the security center and connector visibility in Claude Enterprise**

*What is the security center?*
It is a Claude Enterprise feature for reviewing security posture. The organization's settings for Claude Enterprise are compared with Anthropic's configuration best practices.

*When did it become generally available?*
Anthropic announced general availability for Claude Enterprise customers on December 9, 2026.

*What can people do in it?*
They can see each control's status and download a PDF report. For controls that Claude can't check, they can record attestations.

*Does viewing it require being an Owner?*
No. Role-based access controls let an organization create a custom role that allows people to view the security center without making them an Owner. A security auditor role is the example Anthropic gives.

*How can admins review their organization's connectors?*
The Admin API and the Compliance API both provide this view. For each connector in the organization, admins can see how it is configured, who created it, and who last updated it.

*Was connector visibility released on the same terms as the security center?*
The terms were different. As of December 9, 2026, connector visibility was in beta for Claude Enterprise, with availability varying by organization, while the security center was generally available.

*Were any organizations left out of the connector beta?*
Yes. HIPAA-ready organizations were excluded from it.